**If I happen to be at my desk when a scheduled task kicks off, can I just okay the file right then? My admin has been strict with the approval settings.**

Yes, in Claude Desktop on 3P 20.10192.0 or later. A user at the computer during a scheduled task's run can allow files in that run, and the value of `mcpScheduledTaskApprovalLifetimeDays`, the admin key that governs file approvals for scheduled tasks, makes no difference. First you allow the tool's call in the run. When that call sends a file to a managed MCP server or returns one, Claude asks you about the file next, unless the approval prompt already displayed it. You have five minutes to answer; with no reply in that time, Claude leaves the file unexchanged.